The QuickDesign CLI skill's UGC (creator-style video) pattern for Seedance 2.0 R2V, the reference-to-video model, gives each reference image a fixed label in the prompt. The product image is `@Image1`, the avatar image is `@Image2` and the scene image is `@Image3`, and each file is passed with its own `--reference-image` flag. The prose of the prompt describes only the action and the quoted speech. For a scene such as a kitchen, a bathroom mirror selfie or an office desk POV, Claude asks whether the user has a reference photo of the actual room.

```bash
--reference-image product.jpg \
--reference-image avatar.jpg \
--reference-image scene.jpg \
```